**`NotificationHookInput` (Claude Agent SDK, Python)**

`NotificationHookInput` is the input type for `Notification` hook events in the `claude-agent-sdk` package. It extends `BaseHookInput`, which holds the fields present in every hook input. Two string fields are required: `message`, the content of the notification, and `notification_type`, the type of notification. A third string, `title`, is optional. The `hook_event_name` value is always `"Notification"`.

```python
class NotificationHookInput(BaseHookInput):
    hook_event_name: Literal["Notification"]
    message: str
    title: NotRequired[str]
    notification_type: str
```